Two questions should be asked after every turn streamed through `client.beta.messages.toolRunner` (beta) in the Claude TypeScript SDK. First, did the turn end in `refusal` or `schema_enforcement_failed`? If so, stop. Second, does the turn contain a tool call, and did it end in something besides `tool_use` or `pause_turn`? If so, stop as well. Both answers come from the completed turn that `finalMessage()` returns, through its content and its `stop_reason` field.

```typescript
for await (const messageStream of runner) {
  const message = await messageStream.finalMessage();
  const reason = message.stop_reason as string;
  const hasToolUse = message.content.some((b) => b.type === "tool_use");
  if (reason === "refusal" || reason === "schema_enforcement_failed") break;
  if (hasToolUse && reason !== "tool_use" && reason !== "pause_turn") break;
}
```